A management consultant spends most of her week building client slide decks. She already drafts her thinking in conversation with Claude and wonders whether she can get actual slides out of that work without switching to a separate program and starting over.

Plus AI MCP is a plugin listed on the Claude marketplace for this purpose. It lets users create and edit professional PowerPoint presentations with Plus AI directly from Claude. The listing describes Plus AI itself as "an AI agent and set of tools for professional presentation makers," which is the kind of work the consultant does. To set it up, she uses the Add to Claude link on the listing and connects her Plus AI account. Creating and editing presentations requires eligible account access and uses her Plus AI credits.